`ListConnectors` says "No installed connectors found". So nothing's connected?

That conclusion doesn't follow, according to the `/pre-meeting` skill in Anthropic's Claude for Financial Advisors plugin. The skill warns that `ListConnectors` can return "No installed connectors found" even in a session that has several live, working connectors. In some clients it also renders a card for the user instead of returning any data. For those reasons the skill lets it explain a gap but never establish one. An empty result is read as unknown, never as "nothing is connected". What decides whether a system is usable is whether its tools appear in Claude's tool list or come back from a `ToolSearch` by the system's name.